A bakery owner needs a second shift lead and wants Claude to start drafting a job ad right away. She wonders why Claude asks her questions before producing any text.

She is using the job-post-builder skill in Anthropic's Small Business plugin, which lives in the anthropics/knowledge-work-plugins GitHub repository. The skill begins with Phase 1, a role intake. Its reference file describes the intake as "Everything Phase 1 needs to collect before any research or writing starts."

Later work depends on these answers. The offer delivery preference determines which path the skill takes in Phases 5 and 6, and the interview guide is organized by the interview stages the user describes. For the bakery owner, this means supplying details such as the role title, responsibilities, qualifications and location first. Research and writing follow once the intake is done.